# Reviewer's Checklist for a Model Built with the 3-statement-model Skill

The `anthropics/financial-services` README states that its agents draft analyst work product for review by a qualified professional. These questions test a model against `formulas.md`, the formula reference of the model-builder plugin's 3-statement-model skill.

**Statement links**
1. Do Assets equal Liabilities plus Equity?
2. Does cash flow from operations (CFO) start from income statement net income?
3. Does the change in cash equal CFO + CFI + CFF, adding investing and financing flows?
4. Is ending cash on the cash flow statement the same as balance sheet cash, and does monthly closing cash match annual closing cash?

**Fixed assets**
5. Is ending gross PP&E the beginning balance plus CapEx?
6. Is ending accumulated depreciation the beginning balance plus depreciation expense?
7. Does net PP&E equal gross PP&E less accumulated depreciation?

**Working capital**
8. Is DSO computed as accounts receivable (AR) over Revenue, times 365?
9. Do DIO and DPO divide Inventory and accounts payable (AP) respectively by COGS before multiplying by 365?
10. Is net working capital AR + Inventory − AP, with ΔWC equal to the current figure minus the prior?

**Credit metrics**
11. Does Total Debt include both the current portion and long-term debt, and does Net Debt subtract cash?
12. Are Total Debt / EBITDA and Net Debt / EBITDA both shown, with Interest Coverage as EBITDA over Interest Expense?
13. Is net interest expense divided by Long-Term Debt?
14. Does Debt / Total Cap divide Total Debt by Total Debt plus Total Equity, and Debt / Equity by Total Equity alone?